Reading replies out of a Message Batch (Messages API requests submitted as one array) involves two checks in the Anthropic TypeScript SDK. At the batch level, processing must be finished, which `.processing_status === 'ended'` indicates. At the entry level, the code tests for a result type of `"succeeded"` before it touches the message content. The entries themselves come from awaiting `client.messages.batches.results(batch.id)` and looping over the value with `for await`.

```typescript
const results = await client.messages.batches.results(batch.id);
for await (const entry of results) {
  if (entry.result.type !== "succeeded") continue;
  console.log(entry.result.message.content);
}
```